**Only one of the five jobs in my workflow talks to Claude. Can I enable GitHub's identity token for that job alone?**

Yes. The `id-token: write` permission can be set for a whole workflow or for a single job. It has to be set at one of those levels, because GitHub issues an identity token only to jobs that explicitly request it. Without that token, Workload Identity Federation has nothing to exchange for a Claude API access token.

This is the block to add, shown with `contents: read` beside it:

```yaml
permissions:
  id-token: write
  contents: read
```

Place it at the top of the workflow file, or under the one job that calls Claude. You'll need a repository where you can edit workflow files and grant `id-token: write`.